**Q: One of my MCP operations takes ages to finish. Any standard way to run it async?**

Look at Tasks, an extension to the Model Context Protocol (MCP) that provides asynchronous execution of long-running operations. It comes with polling, mid-flight input and durable handles.

Tasks sits outside the core protocol. Like every MCP extension, it is opt-in and needs explicit support from both the client and the server. Under the 2026-07-28 specification, that support is negotiated through capabilities: clients declare them on each request, and servers declare them in their `server/discover` result. Confirm that both ends support Tasks before you build your long-running operation around it.